Scientific literature, as opposed to patent documents, can be searched from Claude through a patent-focused connector. This kind of material is called non-patent literature, and the search over it goes through OpenAlex. The connector that provides it is Patlytics, whose Claude marketplace listing names non-patent literature search among its read-only tools.